Yuki inherited a Claude agent whose log prints a decimal beside every tool it looks up, and her manager asks what those decimals mean. The code follows the Claude Cookbook's Python recipe "Tool search with embeddings", where every tool and every query becomes an embedding, a vector representing the meaning of its text. Texts with similar meanings have vectors that lie close together in vector space, and the recipe measures that closeness with cosine similarity. The logged decimal is that score.

SentenceTransformer's `all-MiniLM-L6-v2` returns normalized embeddings, so a dot product between the tool array and the query vector gives cosine similarity directly:

```python
similarities = np.dot(tool_embeddings, query_embedding)
```

In the recipe's test, the query "I need to check the weather" scored 0.560 against `get_weather`, 0.508 against `get_forecast` and 0.401 against `get_air_quality`. Yuki can explain that a higher score means closer meaning.